Gabriel juggles work for four clients and often returns to a conversation days later. Finding the right one among his past Claude Code sessions is slow, and he wishes he could call each by a label of his own. He also wants a folder in each project for rules.

Claude Code 2.0.64, a release of Anthropic's agentic coding tool, added named sessions. The `/rename` command names a session. To come back to it from inside the REPL, Claude Code's interactive prompt, Gabriel uses:

```
/resume <name>
```

From the terminal, the equivalent is:

```bash
claude --resume <name>
```

For his second wish, 2.0.64 added support for the `.claude/rules/` directory. Its details are documented at https://code.claude.com/docs/en/memory.